**Q: I'm fine with Claude for Outlook tidying people's inboxes, but I don't want it trashing messages. Does the user's permission mode override whatever I set?**

It doesn't. Add the `mail.delete` slug to `disabled_features`, the configuration key that turns off individual features in the Claude for M365 add-ins. Claude is then stopped from moving mail to Deleted Items or Junk Email in every permission mode. In any add-in that has the slug, the Microsoft 365 connector's tools that delete mail are blocked as well.

Archiving and filing are unaffected, so the inbox tidying you want still works. Set the slug in the manifest's comma-separated list for the whole organization, or return it from a bootstrap endpoint in a JSON array to apply it per user.